During peak hours, Amara notices that Claude Code spends its first several attempts in quick succession while the API is overloaded, then gives up. The QA engineer would prefer the same attempts spaced further apart.

`CLAUDE_CODE_OVERLOADED_RETRY_BASE_DELAY_MS` controls that spacing. It is the starting delay, in milliseconds, of the backoff between retries of a request that the API rejects with a `529` overloaded error. The default is 500. Raising it, up to 32000, spreads the retries across a longer window when the API is at capacity:

```bash
export CLAUDE_CODE_OVERLOADED_RETRY_BASE_DELAY_MS=5000
```

Amara needs Claude Code v2.1.292 or later for the variable. She should also confirm two things about her session, because the setting does nothing when `CLAUDE_CODE_RETRY_WATCHDOG` is set to `1` or when the rejected request was sent in fast mode.